A Java developer building a claims-routing service for an insurer has been handed a single token for Amazon Bedrock, with no IAM role or access keys. The Anthropic Java SDK accepts such a bearer token in place of AWS credentials, in either of two ways. One is to set the `AWS_BEARER_TOKEN_BEDROCK` environment variable and let `BedrockBackend.fromEnv()` read it. The other is to pass the token in code through `apiKey`, along with a region. `BedrockBackend` lives in `com.anthropic.bedrock.backends`.

```java
import com.anthropic.bedrock.backends.BedrockBackend;
import com.anthropic.client.AnthropicClient;
import com.anthropic.client.okhttp.AnthropicOkHttpClient;
import software.amazon.awssdk.regions.Region;

void main() {
    // Option 1: token in AWS_BEARER_TOKEN_BEDROCK
    AnthropicClient client = AnthropicOkHttpClient.builder()
        .backend(BedrockBackend.fromEnv())
        .build();

    // Option 2: token passed in code
    client = AnthropicOkHttpClient.builder()
        .backend(BedrockBackend.builder()
            .apiKey("your-bearer-token")
            .region(Region.US_WEST_2)
            .build())
        .build();
}
```

Either client then calls Claude on the `bedrock-runtime` endpoint with `client.messages().create(params)`, where `params` is a `MessageCreateParams`.